One participant reports the same headache three times, and a data manager setting up a trial database needs to know how such reports will be labeled, counted and tabulated. The protocol should already say, if it follows Section 9.4.4, Safety Analyses, of the FDA clinical protocol template in the clinical-trial-protocol skill of Anthropic's anthropics/healthcare repository.

The template asks how adverse events (AEs) will be coded, for example with the Medical Dictionary for Regulatory Activities (MedDRA). It asks how they will be calculated, for example counting each AE only once for a given participant. It asks how they will be presented, such as severity, frequency and relationship to the study intervention by System Organ Class (SOC) and preferred term groupings. It also asks what will be reported about each AE, such as start date, stop date, severity, relationship, expectedness, outcome and duration.